**`export_usage_to_csv` in the Claude Cookbook**

`export_usage_to_csv` is a Python function in the Claude Cookbook that writes Claude API usage to a CSV file for external analysis. It queries the Admin API endpoint `usage_report/messages` for 30 days by default, reads up to 20 pages, and builds one row per result. The columns are `date`, `model`, `service_tier`, `workspace_id`, `uncached_input_tokens`, `output_tokens`, `cache_creation_tokens`, `cache_read_tokens` and `web_search_requests`. An Admin API key (`sk-ant-admin...`) is required. Its query parameters request daily buckets grouped three ways:

```python
from datetime import datetime, time, timedelta

days_back = 30
end_time = datetime.combine(datetime.utcnow(), time.min)
start_time = end_time - timedelta(days=days_back)
params = {
    "starting_at": start_time.strftime("%Y-%m-%dT%H:%M:%SZ"),
    "ending_at": end_time.strftime("%Y-%m-%dT%H:%M:%SZ"),
    "group_by[]": ["model", "service_tier", "workspace_id"],
    "bucket_width": "1d",
}
```